**`parentSettingsBehavior` alongside deny rules for Desktop's tools**

`parentSettingsBehavior` is a Claude Code setting that, when set to `"merge"`, keeps Claude Code applying the policies that Claude Desktop passes to it. It matters when an administrator adds permission deny rules for Desktop's own tools to a machine that has had no managed settings so far. On such a machine, set the key together with the rules.

```json
{
  "parentSettingsBehavior": "merge",
  "permissions": {
    "deny": ["mcp__terminal"]
  }
}
```